If your Java class carries a constraint outside what the Claude API supports for structured outputs, expect a rejection on your own machine, not a rewritten schema. The Claude Java SDK validates the JSON schema locally instead of transforming it. This applies to the schema derived from any class handed to `outputConfig()`, so leave unsupported constraints off that class.

```java
MessageCreateParams.builder()
    .model(Model.CLAUDE_OPUS_5_6)
    .maxTokens(1024)
    .addUserMessage("Summarize this order.")
    .outputConfig(OrderSummary.class) // OrderSummary: supported constraints only
    .build();
```